Match recaps for a fantasy football league stopped generating an hour after someone pointed the job at Claude Fable 5. The prompt is unchanged, and the Claude API answers every call with a 400:

```json
{
  "type": "error",
  "error": {
    "type": "invalid_request_error",
    "message": "In order to access this model, your organization or workspace must have data retention enabled."
  }
}
```

Editing the prompt won't help. Claude Fable 5 is a Covered Model, one that requires 30-day data retention unless the organization qualifies to use it with zero data retention. This error means the data retention configuration doesn't meet that requirement.

An organization with legacy zero data retention (Legacy ZDR) can enable 30-day retention for the workspace at `platform.claude.com/data-controls/retention`; the setting covers that workspace's requests to every model. Claude Mythos models report the same problem with a 404 `not_found_error` instead.